`workflows: null` in an update request enables dynamic workflows on a Claude Managed Agents (beta) agent of type `multiagent_20261001`, even if they had been disabled earlier. It is not equivalent to leaving the field out. An update that omits `workflows` keeps a disabled setting as it was, so the agent remains unable to start workflow runs.

```
workflows: null                    turns workflows on
(field left out of the update)     workflows stay off
```